`wait_for_idle` is the only one of the nine tools in the Managed Agents MCP server quickstart (`managed-agents/mcp-server-typescript` in Anthropic's claude-quickstarts) that is a shim and not a straight endpoint wrapper. It exists because of a protocol mismatch. MCP works as request/response, whereas a Claude Managed Agents turn completes over SSE (server-sent events). Something therefore has to stream until the session is idle inside a single tool call, and `wait_for_idle` does that job.